**Fixing "Writes to Claude Code settings files are blocked"**

The Claude Code error `Writes to Claude Code settings files are blocked` means that `permissions.blockWritesOutsideWorkingDirectories` is on and Claude tried to write a settings file. There are two ways forward. If you only need one setting changed, open the settings file and make the edit yourself. If Claude should be able to edit settings files again, delete `permissions.blockWritesOutsideWorkingDirectories` from every settings file that sets it, and restart Claude Code afterward.